**I have a small fix ready for anthropics/k12-teacher-skills. Is there any paperwork before they'll take it?**

Yes, one item. The anthropics/k12-teacher-skills repository, which holds the agent skills included with Claude for Teachers, can't accept a contribution until its author has signed the project's Contributor License Agreement (CLA). You don't have to go looking for a form. When you open your first pull request, the CLA bot prompts you with a comment, and replying to that comment is how you sign. The requirement applies once per contributor, so after you have signed, your later pull requests to the repository don't call for another signature.